Sumble, a company research plugin in the Claude marketplace, lists four things that users can do with people, jobs and lists. According to its listing, they can find decision-makers by job function and seniority, enrich contacts with email addresses, track hiring signals from job postings, and build and manage account and contact lists. The listing says the list work happens without leaving the conversation with Claude.